**Q: I figured a custom tool like `show_chart` gets approved with `user.tool_confirmation`, the same as bash. Is that how it works?**

No. Custom tools in Claude Managed Agents take results, not confirmations. You answer one with `user.custom_tool_result`, keyed by `custom_tool_use_id`, and sending `user.tool_confirmation` for a custom tool id returns a 400. In the assistant-ui quickstart from anthropics/claude-quickstarts, `show_chart` is such a custom tool, and the controller answers it automatically as soon as it renders. If the browser tab closes mid-turn before that answer is sent, the answer goes out when the session is next opened.